`user.interrupt` cannot be placed in the `initial_events` array when creating a Claude Managed Agents session, since a brand-new session has no turn to stop. Three further event types are refused in that array for a related reason: `user.tool_confirmation`, `user.tool_result` and `user.custom_tool_result`. These are the tool-result kinds, and no agent turn exists yet for them to respond to. The array, which holds events sent at creation, takes only `user.message` and `user.define_outcome`.